**Can I limit effort for all models in Claude Code except one?**

Yes. `maxEffortLevel` (v2.1.267 or later) caps a session's reasoning effort, and you can repeat it inside a model's `modelSettings` entry. This holds everything to medium but exempts Sonnet 4.6:

```json
{
  "maxEffortLevel": "medium",
  "modelSettings": {
    "claude-sonnet-4-6": {
      "maxEffortLevel": "max"
    }
  }
}
```

The per-model value replaces the top-level one for that model only within the settings source that contains both, such as your user settings or a single managed source. So `"max"` lifts that source's cap alone. If another source, for instance your organization's managed settings, caps effort as well, Claude Code still applies it to Sonnet 4.6.